What if a transcript shows no missing fact, no grader error, no infrastructure fault, no structural problem and no run-to-run noise, yet the Claude-powered app still fails the eval case? The failure should stay outside all five categories. Its poor fit hints that the limit for this group of cases may lie somewhere other than the artifact under tuning. In a stalled `/claude-api hillclimb` loop, the recommended response is to offer the user a change of target.